Lucía teaches an evening coding workshop and needs to email attendees a list of what to install before they try running an agent's tools on Cloudflare.

The Cloudflare Worker self-hosted sandbox demo in anthropics/claude-quickstarts has five prerequisites. Each attendee needs Node 20+, a Cloudflare account, the `ant` CLI at version 2.0 or later, and `jq`. They also need to authenticate the CLI in one of two ways: run the login command once, or export `ANTHROPIC_API_KEY` in their shell.

```sh
ant auth login
```

Each item has a job in the walkthrough. The deploy uses `npm install` and `npx wrangler deploy` to publish the Worker to Cloudflare. The `ant` CLI creates the environment, the agent and the test session, and `jq` reads the resource IDs out of `claude-lock.json`.